**Claude Tag API won't let me delete an active channel. What's the prerequisite?**

Switch Claude off in that channel first. The Claude Tag API usually refuses a removal while Claude is on, which is a safeguard for channels that people are still using.

The order is: look up the channel's ID, which starts with `slch_`, then change the channel's settings so that `enabled` is `false`. In the C# and Go SDKs the field is spelled `Enabled`. After that, check what the channel would inherit and send the delete request with the same ID. Organizations with a restricted compliance configuration, such as zero data retention, are an exception and skip the settings change. The API is in beta and limited to Claude Enterprise organizations.